Three routes lead to the `claude-api` skill, the open-source Agent Skill that gives Claude reference material for the Claude API. First, it ships inside Claude Code and needs no installation there. Second, it installs from the Anthropic skills repository with `npx`:

```bash
npx skills add https://github.com/anthropics/skills --skill claude-api
```

Third, it installs as a Claude Code plugin from the `anthropics/skills` plugin marketplace.